**Loaded view condition for app tool calls**

A loaded view is a precondition for an app tool call in an MCP App. The view is a rendered instance of the app's UI in Claude, and app tools are the actions it registers so that Claude can change what it shows. When that view isn't loaded in the Claude page that the user has open, Claude's call to the tool isn't sent. Claude instead receives an error result stating that the view isn't loaded.